How do you prove end to end that Claude can reach a brewery's batch-tracking MCP server? Its developer has been calling the server directly from a laptop, which never goes through Claude at all.

A Claude Enterprise MCP tunnel is tested with a real tool call made by a member of the organization:

1. The member finds the connector in their connector settings in claude.ai.
2. The member clicks **Connect** to sign in.
3. The member asks Claude to use one of the connector's tools.
4. Within 2 minutes of the call, the developer searches the `mcp-proxy` log for `request completed`.

On Docker Compose, in the deployment directory:

```bash
docker compose logs --since 2m mcp-proxy | grep "request completed"
```

A `status` of `200` or `202` at the time of the request, on the line with the connector's hostname in `request_host`, means the tunnel works. Research preview tunnels need release 3.0.0 or later.